**Q: In a demo, someone told Claude their name and it knew it one message later. Doesn't that prove the server has memory?**

No, the memory in that kind of demo lives in the client. Take this example with the Anthropic Python SDK, where `ConversationManager` is a helper class you write that appends each turn to a list and passes the whole list to `client.messages.create()`:

```python
conversation = ConversationManager(
    client=anthropic.Anthropic(),
    model="claude-opus-5-6",
    system="You are a helpful assistant."
)

response1 = conversation.send("My name is Alice.")
response2 = conversation.send("What's my name?")
```

`claude-opus-5-6` can answer "Alice" on the second call because that request contains "My name is Alice.", the first reply and the new question together. The Claude Messages API itself is stateless, so unless a message thread is in use, recall depends on the client resending earlier turns.